**If my edited avatar comes out too glossy, can't I just restore the phone-selfie feel later, at the Seedance step?**

The QuickDesign skill says that step is too late: by the time Seedance runs, the aesthetic is already locked. In its UGC video workflow, `nano-banana-2` first edits the creator's selfie, and that result becomes the reference image from which Seedance R2V (reference-to-video, listed in the QuickDesign CLI under Seedance 2.0) derives its first frame. For that reason the skill places its edit-not-regenerate rule, which tells Claude to modify the avatar photo rather than compose a new frame, at the `nano-banana-2` image stage and not at the Seedance video stage. A glossy result needs to be addressed in the image prompt.